Omar reorders cleaning supplies for his janitorial company, and the last figure he has for a case of degreaser is months old. He would like to avoid a surprise when the invoice comes.

According to the inventory-planner skill in Anthropic's Small Business plugin, a price question is worth including in the vendor email when the last known price is stale. The skill's sample wording is "is this still USD 14.80 a case?"

The question costs one line. It prevents the variance, a mismatch between the ordered price and the billed price, that the `ap-processor` skill would otherwise flag when the bill arrives. The skill's worked example does the same thing: a three-sentence email to the owner's rep asks whether the filter price still holds. Omar's email would carry a similar line about the degreaser.